A platform engineer at a game studio on Claude Enterprise committed a stray config file to a plugin in the team's Git repository. The repository syncs to the organization's plugin marketplace in Claude, and pushing a fix left the file readable in earlier versions.

Purging it from a synced marketplace takes two syncs. First she removes the plugin's entry from `marketplace.json` and syncs. Next she opens Organization settings > Plugins & skills and confirms that the plugin no longer shows on the "Inventory" tab. Only then does she add the fixed plugin back and sync a second time.

A marketplace with a single plugin needs another route, because a sync removes nothing there. In that case she selects "Delete source," connects the fixed repository and sets access again. Any password or key in the file should be changed before all of this.